**KARP Inspector Lite: an overview**

KARP Inspector Lite is a plugin for Claude Desktop that appears in the Claude marketplace, at claude.com/marketplace/plugins/karp-inspector-lite. Its purpose is semantic codebase search. "Semantic" here refers to meaning: the plugin is meant to let a user locate code by what it means, whereas a keyword search depends on the words typed into the query. The marketplace listing states the idea in one line: "Find code by meaning, not just keywords."

The listing also makes a claim about what it takes to get started, namely "Zero API keys, zero setup." By that description, a person who adds KARP Inspector Lite to Claude Desktop does not have to supply an API key or go through setup steps. The listing page offers an "Add to Claude" link.

Nine tools come with the plugin. In the order that the listing gives them, they are:

1. `search_code`
2. `grep_code`
3. `file_outline`
4. `index_project`
5. `reindex_file`
6. `file_history`
7. `file_diff`
8. `project_stats`
9. `set_project`

The names fall into three groups by the noun that they contain. Two of them mention code (`search_code` and `grep_code`), four mention a file (`file_outline`, `reindex_file`, `file_history` and `file_diff`), and three mention a project (`index_project`, `project_stats` and `set_project`).